**Q: Is the Claude Enterprise security center only a settings checklist? I'd also love to see how much people use Claude and what our custom roles let them do.**

It covers both of those. Beside the security controls, the security center displays adoption and activity figures on how your members use Claude. It also has a roles and connectors view, which shows what each of your custom roles allows across connectors and Claude features.

One condition affects how you read the roles information: custom roles apply only to members whose role type is Custom. A member with any other role type isn't governed by those custom roles. The page is view-only, so reviewing this information doesn't change any settings.